### A context-size token count beside the status line

A token figure on the right side of Claude Code's status line row, in the area that system notifications use outside fullscreen rendering, reports how large the context was according to the most recent API response. It should not be read as the per-turn count next to the spinner, which is a separate number. This counter is added by Claude Code, not by the custom status line script, and it appears once verbose mode is enabled.